**Nested tool schemas look painful as command-line flags. Does the `ant` CLI take a request body when I need a thinking budget, tools and reasoning between tool calls?**

Yes, it reads a YAML body from a heredoc. Reasoning between tool calls is interleaved thinking, and with a manual budget it needs a beta header. Use the `beta:messages create` command and name the header with `--beta`:

```bash
ant beta:messages create --beta interleaved-thinking-2025-05-14 <<'YAML'
model: claude-sonnet-4-6
max_tokens: 16000
thinking:
  type: enabled
  budget_tokens: 10000
tools:
  - name: calculator
    description: Perform arithmetic calculations.
    input_schema:
      type: object
      properties:
        expression:
          type: string
          description: The math expression to evaluate.
      required:
        - expression
messages:
  - role: user
    content: "What's the total revenue if we sold 150 units of product A at $50 each?"
YAML
```

Every entry under `tools` has a `name`, a `description` and an `input_schema`. Note that this header is deprecated on Claude Sonnet 4.6.